**Troubleshooting: four problems that AI Fluency for Scientists addresses**

These entries concern the Claude Academy course AI Fluency for Scientists (beta) and point to the lesson or part that deals with each problem.

**"I asked for a course reminder, but I am not sure that it was set."**
Look for the first reminder. It will be in your calendar, or listed under Scheduled in Claude's sidebar.

**"I skipped a day."**
Resume from the module where you stopped. The opening lesson, "Set a daily reminder," asks for a time that you can keep: 10 minutes that are usually quiet, with a reminder each weekday. Its examples are the first coffee of the day and an incubation.

**"The answers I get are generic."**
AIs tend to answer generically unless they have context about your work. The part titled "Give AI the context and goals it needs" shows what an AI has to know to be helpful, and how to make that context persist from one session to the next. You leave it with an AI that already knows your research, your methods and your goals, along with five experiments to try with it.

**"The AI saves me time only while I am sitting there."**
That limit comes from chat, where you direct every step. The part titled "Learn to work agentically" teaches you to hand over a whole workflow and to know whether you can trust the result. It ends with a tested skill that does part of your work the way you would, and an agent that reports on your field every week.